**`slack_grid_channel` in the `sources` schema**

`slack_grid_channel` is a settings level in the `sources` schema of `anthropic_beta_claude_tag_slack_workspace`, the Anthropic Terraform provider's resource for a Slack workspace the organization has connected, itself or through its Slack Enterprise Grid. The level is found under `enabled`, `environment_id` and `guest_policy`. It has exactly one attribute, the read-only `slack`, which holds Slack's own identifiers for the channel under another workspace.

```text
sources.enabled.slack_grid_channel.slack
sources.environment_id.slack_grid_channel.slack
sources.guest_policy.slack_grid_channel.slack
```